The settings screen of a crossword-construction tool has a dropdown where editors choose which model runs the clue-writing helpers. Its developer wants the dropdown to offer only valid choices.

The helpers run on Claude Managed Agents (beta, header `managed-agents-2026-04-01`), each in its own session thread, the part of a multiagent session where one agent works. Managed Agents supports these 20 model IDs, and they are the ones to put in the dropdown:

- Fable: `claude-fable-5-2`, `claude-fable-5-1`, `claude-fable-5`
- Mythos: `claude-mythos-5-2`, `claude-mythos-5-1`, `claude-mythos-5`, `claude-mythos-preview`
- Opus: `claude-opus-5-6`, `claude-opus-5-5`, `claude-opus-5`, `claude-opus-4-8`, `claude-opus-4-7`, `claude-opus-4-6`, `claude-opus-4-5-20251101`
- Sonnet: `claude-sonnet-5-6`, `claude-sonnet-5-5`, `claude-sonnet-5`, `claude-sonnet-4-6`
- Haiku: `claude-haiku-5-5`, `claude-haiku-4-5-20251001`

Two of the IDs, `claude-opus-4-5-20251101` and `claude-haiku-4-5-20251001`, end in a date that has to be copied along with the rest.